Whether an application uses the beta `mid-conversation-system-clear-at-2026-08-21` decides where it reminds Claude Fable 5.1 to group independent tool calls. An application without the beta writes the reminder as a text block and puts it after the `tool_result` blocks, within the user message that returns them. One that has enabled the beta leaves that user message alone and follows it with a separate `role: "system"` entry carrying `clear_at: "next_user_message"`, which the Claude API calls a turn-scoped system message. In both cases the reminder is the one-sentence batching nudge.